**Why `commands/foo.md` is rejected in `plugin.json`**

A Claude Code plugin whose manifest points at `commands/foo.md` won't pass validation, while `./commands/foo.md` has the accepted form. The reason is the path rule for components: they are located relative to the plugin root and have to begin with `./`. Only two values escape that requirement. A bare `"."` may stand for the plugin root, equivalent to `"./"`, under the `skills` key, and an `https://` bundle URL is allowed under `mcpServers`.

```json
{
  "skills": ["."],
  "mcpServers": "https://example.com/server.mcpb"
}
```